**I've been building math worksheets for years and lean heavily on tape diagrams and number lines. Am I right that Coteach covers those kinds of visuals?**

You are right. Coteach is a plugin that creates K-12 math diagrams directly in Claude, and its Claude marketplace listing names both tape diagrams and number lines among the visual scaffolds it is useful for. A visual scaffold is a diagram that supports a student's understanding. The listing's other examples are arrays, area models, coordinate planes, and fraction models, and it introduces all six with "such as", so they are given as examples. Your worksheet use also matches the listing, which describes Coteach as useful for lesson planning, worksheets, and practice problems.